**Q: Why does it matter whether a supplier rolls tooling into the piece price? The money is the same either way.**

A: Rolling it in hides what drives the price. Claude for Manufacturing's supplier-quote-request skill covers this in its bid-comparability reference, which says tooling and NRE (non-recurring engineering) must be priced separately and never folded into the piece price. The illustration it gives is a supplier who buries $8,500 of tooling in the unit price at 1,000 pieces. That supplier looks expensive at 1,000 and cheap at 10,000, and the buyer cannot see why. The quote request should therefore demand tooling and NRE as their own priced items in every bid.